Why was this code written the way it was? Which of two documents that disagree is the current one? What did a ticket decide, and what is production doing at this moment? A coding agent that knows only the code cannot answer these questions, according to a listing on the Claude marketplace. The listing belongs to the Unblocked plugin, which claims to supply the answers as what it terms "organizational understanding."